# How to end an in-app cloud sign-in in Claude Code so that its tokens stop working

This procedure is for organizations that manage Claude Code in the terminal from the Enterprise Admin Console and use in-app Google, Workforce Identity, or Entra ID sign-in. Deleting a sign-in from a computer and revoking it at the service that issued it are separate steps.

1. **Know what is stored.** The in-app sign-in is in Claude Code's credential store. On macOS, the store has only a key, and the tokens are in an encrypted file under `.credentials.json.sealed` in the configuration directory, which Claude Code deletes after 30 days without use. Workforce Identity sign-in stores the Google Cloud access token and any refresh token that the identity provider returns, but not the ID token.

2. **Have the developer log out.**

   ```
   claude auth logout
   ```

   The command removes the in-app sign-in from the computer. For in-app Google sign-in, it also revokes the sign-in at Google.

3. **Revoke Workforce Identity and Entra ID sessions yourself.** The logout revokes nothing at your identity provider or at Microsoft. To disable a stored refresh token, revoke the developer's sessions at the identity provider or in Microsoft Entra ID.

4. **Don't count an automatic deletion as a revocation.** Claude Code deletes the in-app sign-in, with no revocation, when the organization sign-in ends or when `claude auth login` signs in another Claude account or organization. Signing the same account in to the same organization again keeps it.

5. **Remember the collector.** If **Collector authentication** is **Reuse the inference credential**, Claude Code 2.1.345 and later sends your OpenTelemetry collector the Workforce Identity or Entra ID access token, and the sign-in screen names the host under `Telemetry collector that also gets your token`. The Google Cloud token covers everything the developer can reach in Google Cloud, and the Microsoft token covers the Azure AI services they can reach.